**I tried adding Claude to a channel and Slack told me "You don't have permission to invite people to this channel". Is there any way around that?**

That Slack message means the channel or the workspace limits who can add people. You have two ways to get Claude in so that you can use Claude Tag, the feature in which Claude takes on tasks in Slack:

1. Open **Channel details** → **Agents & apps**, select **Add**, and pick **Claude**. Some Slack versions label that section **Integrations**.
2. Find someone who is allowed to add people to the channel and ask them to add Claude.

Claude works only in channels it has been added to, so one of these has to succeed first.